**Q: Our shopping agent's evals nearly all start from an empty chat. Is that a problem?**

It probably is. In "A guide to the anatomy of effective commerce agents" (Anthropic, September 2, 2026), Ali Shazal and Matthew Koen said they had observed most suites to be heavy on clean-state cases, meaning tests that begin with no complicating history. They advise making sure a share of cases start from long, messy, or contradictory conversation histories. A case should encode the preconditions of a failure and not just the task. If a behavior only emerges after a busy first turn with several tool calls, or after an earlier contradiction, a clean-state case passes on every config and provides no meaningful data.